Preserved thinking covers every API account on Claude Fable 5.2 and Claude Mythos 5.2, whatever the account's creation date. Under this Messages API rule, a thinking block (Claude's encrypted reasoning record) must come back with the same system prompt, tools, and messages that produced it, or the request returns an error by default. The date cutoff of August 31, 2026 (00:00 UTC), which exempts older accounts on Claude Fable 5.1, Claude Opus 5.5, Claude Sonnet 5.5, and Claude Haiku 5.5, gives no exemption on these two models.